# Worked example: following a proposal run and checking its outline

This example traces a Claude Managed Agents session (beta `managed-agents-2026-04-01`, Anthropic Python SDK `anthropic>=0.121.0`) from the Claude Cookbook, in which a coordinator agent named "Proposal Writer" builds a two-page sales proposal for Meridian Health. The agents use `claude-opus-5` by default.

**The hand-offs.** Three subagents do the specialist work: `prospect_researcher`, `case_study_picker` and `pricing_modeler`. The coordinator does none of that work itself and instead decides the order. The researcher and the pricing modeler can start in parallel, while the picker has to wait for the researcher's findings because it needs the prospect's priorities to score relevance.

**The reading load.** In the demo, the picker goes through seven case-study files. A production library would mean hundreds, and assigning that reading to a subagent keeps all of it out of the coordinator's context.

**The result.** The coordinator saves `proposal.md` with its `write` tool, so the text can be recovered from that tool-use event in the session's event log. Here `client` is an `anthropic.Anthropic()` client and `session` is the finished session:

```python
BETAS = ["managed-agents-2026-04-01"]

proposal = ""
for ev in client.beta.sessions.events.list(session.id, limit=1000, betas=BETAS):
    if (
        ev.type == "agent.tool_use"
        and ev.name == "write"
        and ev.input["file_path"].endswith("proposal.md")
    ):
        proposal = ev.input["content"]
        break

for line in proposal.splitlines():
    if line.startswith("#"):
        print(line)
```

The last loop prints only the Markdown headings. They can be compared with the five sections that the coordinator's prompt asks for: Executive summary, How we help, Proof, Investment and Next steps.